A site reliability engineer wants to check what her current Claude Code session is called, but the top line of `/list-agents`, which normally shows that name, is missing.

Her session is connected to Remote Control, the connection that links Claude Code sessions across machines. In that state `/list-agents` omits the own-name line unless she typed the name at this terminal, through `--name` or through `/rename` plus the name, since she launched or last resumed the session. She can fix it by typing this at the session's own keyboard, choosing a name that isn't in use:

```text
/rename oncall-runbook
```

Running `/rename` with an unused name at a session's own keyboard gives that session a name that shows up in the output, which also works for her other local sessions.